**/campaign-plan**

`/campaign-plan` is a skill in the Marketing plugin for Claude Cowork. Running it generates a full campaign brief. The brief covers six areas: objectives, audience, messaging, channel strategy, content calendar, and success metrics. It sits in the same plugin as `/performance-report`, the skill that builds marketing performance reports, but its output is a plan for a campaign rather than a report on results.